An angel investor notices that founders now arrive at first meetings with working demos. She wonders whether faster building means fewer of these companies will fail for lack of customers.

Anthropic's Founder's Playbook predicts the opposite. It cites a figure that 42% of startups failed because they built something nobody wanted, and notes that this was true even before the current era of agentic coding. It then argues that agentic coding solutions like Claude Code have drastically collapsed the distance between "I have an idea" and "I have a product", and it says the failure rate is only going to climb.

The 42% is a cited figure about the past, while the rise is the Playbook's forecast. Its reasoning is that easy prototyping lets founders skip validating whether people need and will use the product. For the investor, a demo leaves that question open.